**Worked example: a Detroit tech workforce toolkit built with Claude**

Claude Academy's example follows a planner who asks Claude for a program design toolkit in Excel.

**The program facts.** The prompt opened with the target population: young adults ages 18-26 from underserved Detroit communities preparing for entry-level IT careers, 120 participants annually. The structure was a 6-hour virtual course plus 4 one-on-one career coaching sessions. The target outcomes were 80% course completion, 60% job placement within 90 days and a $40K average starting salary.

**The component list.** The prompt then named what to build: a program description with mission and goals, a logic model running inputs → activities → outputs → outcomes, a SWOT analysis with recommendations, an evaluation framework with indicators and data collection methods, resource planning (staffing, budget) and an executive dashboard.

**The required context.** A toolkit like this also needs the program's Theory of Change model, which is its account of how actions produce impact, or documentation of its inputs, outputs, immediate outcomes and goals. It can be given as "If we do X → then Y happens → leading to Z impact".

**The result.** Claude returned six interconnected sheets: Executive Dashboard, Program Design Template, Logic Model, SWOT Analysis Matrix, Evaluation Framework and Resource Planning.

**A next step.** A follow-up prompt can ask Claude for a further sheet, a Gantt-style timeline of the first year. Its phases are planning/partnership development, staff hiring and training, participant recruitment, program launch and ongoing operations, with key milestones, dependencies and decision points included.